A support engineer, Aiko, is about to answer a bug report. She would like to know the customer's plan, whether they have escalated before, and whether a workaround already exists, without opening several systems herself.

The /draft-response skill of Anthropic's customer-support plugin (anthropics/knowledge-work-plugins) names two sources for this by placeholder, and both carry the condition "if connected". Claude is told to consult `~~CRM` for account details and plan level, contact information and key stakeholders, and previous escalations or sensitive issues. It is told to consult `~~support platform` for related tickets and their resolution, known issues or workarounds, and SLA status and response time commitments. Aiko's questions about the plan and past escalations fall under the CRM, and the workaround falls under the support platform. The skill points to CONNECTORS.md for checking which tools are connected.